**Starting a fresh Python project that uploads files for Claude. Which version of the `anthropic` package should I pin, and which opt-in flag do I turn on?**

Pin `anthropic` at 0.124.0 or later, and skip the flag, because none is needed. The Files API has left beta, so Python code reaches it through `client.files` on an ordinary client, with no beta header:

```python
import anthropic
from pathlib import Path

client = anthropic.Anthropic()
uploaded = client.files.upload(file=Path("report.pdf"))
print(uploaded.id)
```

The printed ID is what you pass as `file_id` in Messages API content blocks. Older code may send the beta header `files-api-2025-04-14`, which a new project has no reason to copy. The Files API is not available on Amazon Bedrock or Google Vertex AI.